Get Claude Code Usage Report (`GET /v1/organizations/usage_report/claude_code`) is a beta Claude API endpoint that returns daily aggregated usage metrics for Claude Code users. Its 200 response is a `BetaClaudeCodeUsageReport` JSON object with three top-level fields. `data` is the array of usage records for the requested date, `has_more` is a boolean that is true when records remain beyond the current page, and `next_page` is a cursor string or null. The outline below leaves the records out of `data`.

```json
{
  "data": [],
  "has_more": true,
  "next_page": "page_MjAyNS0wNS0xNFQwMDowMDowMFo="
}
```